The month-end-prep skill in Anthropic's Small Business plugin describes the "Not available" line of a close packet as protection for the business owner. That line names any system whose activity was left out of the month-end close, such as Stripe with expired auth in the skill's example. In the skill's words, "A close packet that silently omits a processor is worse than one that says it did."